A backend developer for a recipe site must embed dish thumbnails in the data his server returns to an in-chat widget, and he worries about slow or failing image hosts.

External images are blocked in MCP-app widgets, so Anthropic's `build-mcp-app` skill (`mcp-server-dev` plugin) inlines them server-side with a helper named `toDataUrl`:

```ts
async function toDataUrl(url: string): Promise<string | undefined> {
  try {
    const res = await fetch(url, { signal: AbortSignal.timeout(5000) });
    if (!res.ok) return undefined;
    const buf = Buffer.from(await res.arrayBuffer());
    const mime = res.headers.get("content-type") ?? "image/jpeg";
    return `data:${mime};base64,${buf.toString("base64")}`;
  } catch {
    return undefined;
  }
}

// in the tool handler
const inlined = await Promise.all(
  items.map(async (it) =>
    it.thumb ? { ...it, thumb: await toDataUrl(it.thumb) ?? it.thumb } : it,
  ),
);
```

`AbortSignal.timeout(5000)` bounds each fetch. The MIME type comes from the response's `content-type` header and defaults to `image/jpeg`. A bad response or a thrown error yields `undefined`, and in that case `?? it.thumb` keeps the original URL.